**Q: When "No chest pain" comes out as chest-pain-present, my sense is the model spotted the phrase fine and just tagged it wrong. Is that how the clinical-note-extract skill explains it?**

Yes. The skill's `failure-modes.md` file, in Anthropic's anthropics/healthcare repository, names this error assertion flattening and calls it "a labeling problem, not a detection problem". By its account, the model usually finds the negated or hypothetical mention and then reports it under the wrong polarity, for example as present when the note denied it. The remedy is a fixed assertion taxonomy, a set list of classes for what the note asserts about a finding. It is defined in `assertion-classes.md` and forces the distinction.